The team behind a payroll product has plenty of experience with typed APIs and none with language models. Their lead worries that letting Claude look up pay periods will require an unfamiliar architecture.

Tool use in the Claude API can be integrated like any other typed interface, in three moves. First, define the schema for the pay-period lookup. Second, handle the callback when a call arrives. Third, return a result. Under this contract the model behaves less like a text generator and more like a function that the application calls.

One thing differs from a classical API. The caller on the other side is a language model, and it chooses which function to call based on the conversation. An employee's question, as Claude reads it, decides whether the lookup is requested.